**What never reaches a verdict in the Security posture comparison**

A control you hold activities for may be missing from the Compliance API's Security posture response. Report it as not in the response, because calling it `passed` is never correct. An entry may instead be present as `not_applicable`, `descriptive`, or `not_evaluated`; skip it, and in the last case disregard that run for the control. An activity may carry an unfamiliar `action`, outside `attested`, `changed`, `renewed`, `cleared`, and `lapsed`; exclude it and flag the new value a single time. These exclusions come from the set-aside rules.